**How do I get my GitHub repo into a Claude Managed Agents session so the agent can work on the code?**

Add a session resource of type `github_repository` when you create the session. A resource is something you attach to a session through the `resources` array of `sessions.create()`. Claude Managed Agents clones the repository into the session container during initialization, before the agent begins execution, so the files are already on disk when the agent starts. The agent can then read, edit, commit and push by running `git` through its `bash` tool. In TypeScript, with an existing agent and environment ID:

```ts
const session = await client.beta.sessions.create({
  agent: agent.id,
  environment_id: envId,
  resources: [
    {
      type: 'github_repository',
      url: 'https://github.com/owner/repo',
      authorization_token: process.env.GITHUB_TOKEN,
    },
  ],
});
```